A design system in Claude is a reusable record of a brand's colors, typography, components, and layout patterns. Once it exists, Claude applies those elements to every new design and deck. Claude builds the design system by extracting them from assets that the user supplies, such as a codebase, a slide deck, or another design reference. Design systems are a beta feature on Claude's Pro, Max, Team, and Enterprise plans.